The `tool_result` user message continues a Claude API turn in which Claude called both a server tool (run by Anthropic) and a client tool (run by the application). Its content is one `tool_result` per client `tool_use` block and nothing else; extra content such as text makes the request fail with a 400 error when Claude called the server tool directly.

```json
{
  "role": "user",
  "content": [
    {
      "type": "tool_result",
      "tool_use_id": "toolu_01PjgRJLbXrXEMZwDNYLnBqk",
      "content": "Linux demo-host 6.8.0-52-generic x86_64 GNU/Linux"
    }
  ]
}
```